A sales director has a deal closing on Friday. The company's lawyer is travelling, and a paralegal has sent over an AI-generated analysis of the customer's contract. The director asks whether she can sign on the strength of that analysis alone.

The analysis came from Anthropic's Legal Productivity Plugin, in the GitHub repository anthropics/knowledge-work-plugins, and the plugin's disclaimer says she should not rely on it unreviewed. It states: "This plugin assists with legal workflows but does not provide legal advice." It continues: "Always verify conclusions with qualified legal professionals. AI-generated analysis should be reviewed by licensed attorneys before being relied upon for legal decisions."

Signing a contract is a legal decision, so the next step is to get the analysis in front of a licensed attorney. The director should act on its conclusions only after that review.